**Anthropic Python SDK 0.8.0: the Messages endpoint**

Version 0.8.0 of the Anthropic Python SDK (anthropic-sdk-python), released 2023-12-19, added the Messages endpoint of the API. Streaming helpers, which assist with responses that are delivered as a stream, shipped alongside the endpoint in the same release. Messages was reported as generally available later, in version 0.16.0 of the Python SDK on 2024-02-13.